**Checking `forceLoginOrgUUID` and `otlpContentCapture`**

`forceLoginOrgUUID` and `otlpContentCapture` are Claude Desktop policy keys that an administrator tests by using the app on a managed computer after restarting it. For `forceLoginOrgUUID`, sign in with an account that isn't in the organization; Claude Desktop shows "This account is not approved by your enterprise admin". For `otlpContentCapture`, run a Cowork task and read the events that the Cowork monitoring collector receives. They should contain no prompt text, model responses or tool inputs.